Storage and encryption is one group of Admin API sensitive actions: requests that change where a Claude Console organization's data is stored or how it's protected. By default they need an access token with the `org:admin` scope. Under `/v1/organizations` the group includes:

```
POST /external_keys
POST /external_keys/{external_key_id}
POST /external_storage
POST /external_storage/{external_storage_id}
POST /external_storage/{external_storage_id}/activate
POST /providers/google/projects/{project_number}/data_controls
```

The last one sets encryption keys or buckets for Claude Models on Google Cloud (Google managed). A Console Admin API key can't send it even when the exception for API keys is on.